# A `--send` Run of `/ip-legal:takedown`, in Sequence

The command `/ip-legal:takedown --send`, from the ip-legal plugin in Anthropic's anthropics/claude-for-legal repository, drafts a DMCA §512(c)(3) takedown notice. The skill sets this order of events for Claude.

**Before the mode starts.** Claude reads the `## Matter workspaces` setting in the user's practice profile, the plugin's configuration file. It moves on if `Enabled` is `✗`. If workspaces are on but no matter is active, it asks which matter applies and offers two routes: `/ip-legal:matter-workspace switch <slug>` or the reply `practice-level`.

**Identification.** The copyrighted work is identified first, and the infringing material second.

**First checkpoint.** The fair-use gate, which the skill labels *Lenz*, comes next. A finding that fair use is "debatable" or "likely" halts the draft and routes the matter to attorney review.

**Belief and authority.** When the first gate is passed, the run covers good-faith belief and then accuracy and authority.

**Drafting.** Claude drafts the §512(c)(3) notice.

**Second checkpoint.** What the skill calls the loud gate, a perjury / §512(f) check, runs before delivery. It is separate from the earlier fair-use gate and has to run before any final output is written. The `--counter` mode, which drafts counter-notices, places its own loud gate at the same point.

**Output.** Claude writes the output. The outgoing notice goes to the service provider's designated agent, and it must not carry the header `PRIVILEGED & CONFIDENTIAL — ATTORNEY WORK PRODUCT`. The skill explains that the notice is a statement made in a statutory process and is not privileged, and it applies the same rule to outgoing counter-notices. Internal drafts, pre-send briefs, fair-use analyses and triage memos keep the header, as set in the plugin config's `## Outputs` section.